**I thought tool clearing in the Claude API deleted the whole tool exchange. Why are the call arguments apparently left in?**

That is the default behavior. Tool result clearing (`clear_tool_uses_20250919`), one strategy of the beta context editing feature enabled with `context-management-2025-06-27`, removes only the results unless told otherwise. Claude's original tool calls, parameters included, remain visible in the context.

The switch is `clear_tool_inputs`, whose default is `false`. Enable it and the tool call parameters are cleared together with the results. In Python:

```python
context_management = {
    "edits": [
        {
            "type": "clear_tool_uses_20250919",
            "clear_tool_inputs": True,
        }
    ]
}
```

Leave the option off if you want Claude to keep seeing which arguments it sent in earlier calls.